**Mixed signals in a restaurant ordering tool**

Two agents share a session in a restaurant group's purchasing tool. One compares supplier prices and has just paused at the spending cap. The other is waiting for a chef to approve an order. The monitor expects a session-wide out-of-funds status, but it sees a request for action.

Claude Managed Agents is behaving as designed. When one thread is paused at the budget cap and another waits on a tool ask, meaning a tool call that needs a confirmation or a result from the app, the session-level `stop_reason` is `requires_action`, not `budget_reached`. The app responds as usual, here with `user.tool_confirmation`, since settling the ask triggers no model request. The approval does not restart the price-comparison thread, though. Work paused at the cap resumes through a budget update: a value above the consumed list cost, or `"budget": null`.